# How to Stop a Zoom WebSocket Reconnect Loop

These steps follow the WebSockets troubleshooting guide in the partner-built Zoom plugin for Claude, published in Anthropic's knowledge-work-plugins GitHub repository. They apply when a client for a Zoom WebSockets event subscription keeps dropping its connection, or gets caught in a reconnect loop, where it connects, is disconnected and connects again.

**Step 1. Work out which cause fits.** The guide lists three common ones:

- The access token has expired. Its lifetime is typically around 1 hour.
- The limit of one connection per subscription is in play.
- The client does no heartbeat or keep-alive handling, the periodic signalling that keeps a connection marked as in use.

**Step 2. Refresh the token early.** Rather than waiting for expiry to break the connection, refresh the access token proactively, then reconnect using the new token.

**Step 3. Space out the retries.** Implement exponential backoff with jitter. Exponential backoff means the wait grows after each failed attempt, and jitter means adding a random variation to that wait.

**Step 4. Count the open connections.** Zoom allows a single connection for each subscription, and the guide warns that a newly opened connection may close the one that was already there. Check whether anything else is connecting with the same subscription, and make sure that only one connection for it is active at a time.